**What's the quickest way to check whether my system prompt and tool choices actually work for a Managed Agents agent?**

Use the inline session runner in the Claude Console. It is the fastest way to confirm that a system prompt and tool selection give the behavior you expect. After configuring the agent in the Console agent builder for Claude Managed Agents (beta), start a test session directly from there. You can send the agent messages and watch the event stream, all without leaving the page. If the agent doesn't behave the way you intended, you are still in the builder, where you can edit the prompt or change the tools and then test again. No client code is needed for this loop.